**Two workflows, one feature: which one gains from programmatic tool calling?**

*Question:* Workflow A pulls a metric for each of many servers. Workflow B debugs an outage, choosing each query after reading the previous output. Would programmatic tool calling on the Claude API speed up both?

*Answer:* Workflow A is the candidate. With programmatic tool calling, Claude writes a single script that makes a whole run of tool calls, and the model isn't sampled again until that script finishes. That suits calls with no reasoning needed between them, like your metric pulls. Workflow B gains little, because every call depends on reading the last result. The feature also has a fixed overhead, so A would gain little if it shrank to a few small calls. Time it on your eval before adopting it.